**Design note: why the results page cannot quote test cases**

*Context.* In an eval hillclimb run with the Claude API skill, one session proposes changes to the app under test round after round, and each resulting variant is scored on a train split and a held-out test split. That same session may also build a custom HTML results page alongside `report.html`.

*Constraint.* The held-out set has to stay held out. The session that proposes changes must not see held-out content, which restricts what the page may display. Whatever the page does show about a test case must not feed the next change.

*Decision 1: generate the page with a script.* The proposing session reads no transcripts itself, so a script reads the files and writes the HTML.

*Decision 2: restrict what the script embeds.* Scripting alone does not protect the split. The session opens the finished page to check it, and at that moment it reads everything the script put there. Test-split transcripts, artifacts and judge explanations (the grader's written reasoning) are therefore never opened, quoted or embedded. The page carries a link to each file.

*Decision 3: quote only what is already quoted.* Each round has a `change.md` describing its change. A transcript line may appear on the page only where `change.md` already quotes it.

*Interaction with grades.* The general rule is that a displayed grade has the case's expectation and the grader's reasoning next to it. For a test-split case, the judge explanation is linked rather than printed. A second limit concerns a different reader: if the app under test can read the flow directory, where the page is saved, expected answers are left off the page.